A volunteer maintainer is looking over a contributor's changes and has three worries: whether the notebook is well made, whether the model names in it are valid, and whether its links work. Claude Cookbooks (anthropics/claude-cookbooks) has a slash command, a command typed with a leading `/`, for each of these. Its CLAUDE.md says all three are available in Claude Code and in CI.

- `/notebook-review` reviews notebook quality.
- `/model-check` validates Claude model references.
- `/link-review` checks links in changed files.

She matches each worry to its command. The model check relates to the repository's rule of using current Claude models by non-dated alias, such as `claude-sonnet-5-5`. The scope of `/link-review` is the changed files, which suits a review of one contribution. In the project layout, Claude Code commands and skills are kept in the `.claude/` directory.